**A newcomer asks:** I got two different complaints about project IDs while listing cloud sessions with the Claude Compliance API. Aren't they both just saying the ID is wrong?

```text
project_ids[] holds a value that is not a valid project id.
project_ids[] does not take this kind of project yet.
```

**Answer:** They describe different problems, though both are 400 `invalid_request_error` responses from `GET /v1/compliance/apps/sessions/remote`.

The first says that one of your values isn't a valid project ID, so check what you sent. The second says that the ID belongs to a classic project, and the filter takes only projects in the new projects experience.

For a classic project, list without `project_ids[]` and match on each session's `claude_project_id`. Be aware that the unfiltered list leaves out some sessions.